**I clicked no when Claude Code asked about a project's MCP server, and now I want it. How do I undo that?**

You're likely seeing `Rejected (see disabledMcpjsonServers in settings)` from `claude mcp get <name>`. It marks a `.mcp.json` server that an entry in the `disabledMcpjsonServers` setting rejects, and `claude mcp list` doesn't print it. Since the rejection came from your own answer to the prompt, run this from the project folder:

```bash
claude mcp reset-project-choices
```

Be aware that it resets your approvals as well as your rejections of the project's MCP (Model Context Protocol) servers. Afterward, run `claude` in the same folder and approve the server.